**In older agent setups I let the model wrap up once the session got long or a tool call failed. Is that still what's recommended for Claude Fable 5.1?**

The recommended autonomy system prompt block says otherwise. Neither a long context nor a long session counts as a reason to stop, and errors are something to retry. Before ending a turn, Claude Fable 5.1 is told to inspect its final paragraph. If that paragraph is a plan, an analysis, a question, a list of next steps, or a promise about undone work ("I'll…", "let me know when…"), it should perform that work with tool calls, gathering missing information itself. Only two endings are allowed: the task is complete, or progress is blocked on input that only the user can supply.